**Reconstructing the history of a role**

To audit how a role was handed out and how its permissions changed over time, the Claude Compliance API directs you to recorded events. Query the Activity Feed for RBAC (role-based access control) activity types, for example `rbac_role_permission_added` for permission changes and `rbac_role_assigned` for assignments. If the question is only about today's state, meaning the permissions the role holds at this moment, the right call is List Compliance Role Permissions.